The `/customer-research` skill in Anthropic's customer-support plugin lists five situations in which a question should be answered directly instead of escalated. Official documentation clearly addresses it; multiple reliable sources corroborate the answer; the question is factual and non-sensitive; the answer involves no commitments, timelines or pricing; or similar questions have been answered before with confirmed accuracy.